**Q: When my MCP server handles a tool call as a task, does Claude Code wait a while first and only background it if it drags on?**

No, there is no waiting period. With MCP tasks, a public beta announced on Nov 6, 2026, Claude Code sends the call to the background right away as soon as the MCP server runs it as a task. Claude carries on with other work in the meantime, and when the job ends, its result comes back to Claude. The trigger is the server's choice to run the call as a task, so the server has to support tasks for this to happen.